**Restricted sandboxes that refuse to start**

A data-cleaning service runs its agents' code in sandboxes with limited outbound access, on a Kubernetes cluster that has IPv6 and a DNS cache on each node. It uses self-hosted Claude Managed Agents 0.16.0 and wants no surprises when moving to 0.20.0.

The concern applies to Kubernetes upgrades from 0.16.0 or earlier where `egress.mode`, the setting for sandbox outbound access, is `closed` or `gateway`. On the new release, a sandbox won't start if it finds either of two routes open. One is a path to the internet over IPv6. The other is access to node-level DNS, with NodeLocal DNSCache as an example.

The team can find out in advance by running the startup checks themselves. Any route that the checks show open must be closed, or the service's sandboxes stay down after the upgrade.